When leads in a CRM have no company record, their company size and industry can be filled in by an extra tool. Such a tool costs credits per row, so onboarding in Anthropic's Small Business plugin never asks for it first and names no vendor for it. An owner who has one connects it after the CRM, and the `lead-triage` recipe draws on it; otherwise `lead-triage` proceeds without it. The `smb-onboard` checklist calls this optional third category for customer follow-up lead data and enrichment.